To give a generated company data analysis skill the SQL guidance that matches its warehouse, the matching dialect material is taken from `sql-dialects.md` and inserted into the new skill. It goes under a heading that ends with the company's warehouse type, written `## SQL Dialect: [WAREHOUSE_TYPE]`. That heading opens the SQL Dialect section of `skill-template.md`, the template of the data-context-extractor skill in the data plugin of Anthropic's anthropics/knowledge-work-plugins repository.